Every project at an architecture firm gets its own Slack channel, and months ago an admin gave Claude access to a drawings repository for all of them at once, based on their names. A developer now generates a map of that access and gets almost no channels.

The map is built on the Claude Tag API, which is in beta and available to Claude Enterprise organizations only. The access lives in a Claude Tag Bundle, a named set of access such as connectors and repositories, and the map reads the Bundle's targets. Targets show only attachments to channels and workspaces. The admin used a rule that covers many channels, attaching the Bundle to channels by name, and such a rule doesn't appear among the targets.

The developer looks the rule up in claude.ai and adds it to the map by hand, next to the API's `slack_channel` and `slack_workspace` targets.